**Why an old environment activity has no script digest or counts**

An environment activity fetched from the Claude Compliance API (`GET /v1/compliance/activities`) can predate some summary fields for Anthropic-hosted environments, in which case they may be missing. Absence is therefore different from "no script": where the script fields are present and no init script is set, the size is 0 and the digest is that of the empty string. The four `anthropic_cloud` config fields that older records may omit are `num_packages`, `num_environment_variables`, `init_script_size_bytes` and `init_script_sha256`.